**Q: To keep my history tidy, I drop the reasoning parts and send only the tool request back to the Claude API. That's fine with Claude Sonnet 5.5, right?**

No. When you continue a conversation that combines thinking with tools, send the previous assistant turn back whole and exactly as you received it. Thinking blocks hold Claude's reasoning, carry a signature, and are bound to the conversation prefix, meaning everything that came before them. That rules out filtering, editing or reordering. Keep the `thinking`, `redacted_thinking`, `text` and `tool_use` blocks in their original order.

With the Anthropic Python SDK, the simple way is to append `response.content` to your message list without touching it:

```python
full_conversation.append({"role": "assistant", "content": response.content})
```

Do this on every follow-up request, before adding the user turn that carries your tool results.